**What the Miro connector is pitched for**

The Miro connector's listing on the claude.com marketplace presents it as a way to run three kinds of session: workshops, sprint planning and product strategy. According to the listing, Claude generates the material for those sessions on Miro boards, including layouts, frames, sticky notes, images, docs, diagrams and tables. The list closes with "and more", so it is not presented as complete.